A skill in Claude Code is a set of instructions kept in `.claude/skills/` whose body loads into context only when the skill is invoked. Anthropic's article "Steering Claude Code: when to use CLAUDE.md, skills, hooks, and subagents," dated June 18, 2026, says procedures belong in skills. It lists a 30-line procedure written into CLAUDE.md as a case where another location should be considered. A deployment runbook and a security review checklist are its examples of material that should be stored as skills.